Halfway through a refactoring job on a remote server, a backend developer looks at Claude Desktop and finds a card titled `Session was interrupted`. She considers opening a new conversation and pasting in her original instructions.

The existing SSH session offers a way to carry on. The card means that the session stopped, for example because the Claude Code process on the remote machine ended. She can select **Try again** on the card, or send this message in the conversation:

```text
continue
```

There is one exception, so she reads the card's text before acting. If it tells her to send her message again, she resends that message instead of selecting **Try again** or sending `continue`. If the same card keeps coming back, the next step is to get Claude Desktop's logs.